During testing, a QA analyst finds that a Zoom Contact Center app gets no information about the interaction the agent is handling, and she needs an orderly way to narrow it down before filing a bug. For missing engagement context, the Contact Center troubleshooting guide of the Zoom plugin (a partner-built Claude plugin in the repository anthropics/knowledge-work-plugins) lists three numbered checks. The first is to confirm the running context, because an app outside Contact Center context is one likely cause. The second is to confirm that the capabilities include the engagement APIs and events, since SDK capabilities missing from `config` is another likely cause. The third is to confirm the app manifest and feature toggles. She records the result of each check, in that order, in her report.